**The Owner switched it on, but nobody can connect**

Darnell owns his marketing agency's Claude Team account. He enabled Outlook and SharePoint access for Claude an hour ago, yet the account managers still cannot link their work accounts.

On Claude Team and Enterprise plans, the Microsoft 365 connector needs two approvals, in order:

1. An Owner enables it in Claude at Organization settings > Connectors > Browse connectors > Add "Microsoft 365." Until then, team members have no access.
2. A Microsoft Entra Global Administrator completes individual authentication and grants consent on behalf of the whole organization.

Darnell has finished only the first step. No team member can connect until the second is complete, so he needs to bring in whoever holds the Global Administrator role in the agency's Entra tenant.